**`items.limits.source` in `anthropic_workspace_rate_limits`**

`items.limits.source` is a read-only nested object in the `anthropic_workspace_rate_limits` data source of the Anthropic Terraform provider, which is in public beta. Each element of `limits` describes one limiter type, such as `requests_per_minute`, and carries a numeric `value`. The `source` object beside it records where that number comes from. It has two attributes, `organization` and `workspace`, one for each possible origin. The output below reads it from the first limit of the first entry.

```hcl
data "anthropic_workspace_rate_limits" "example" {
  workspace_id = var.workspace_id
}

output "first_limit_source" {
  value = data.anthropic_workspace_rate_limits.example.items[0].limits[0].source
}
```